A tutoring startup runs its homework helper on Claude Managed Agents. After reading that editing earlier turns can invalidate Claude's reasoning, the team schedules a sprint to audit how its chats are stored and replayed.

That sprint isn't needed. The concern is preserved thinking: on models such as Claude Fable 5.2, each `thinking` block's `signature` records the conversation that produced it, and the API requires a match when the transcript is sent back. Migration work belongs to integrations that rewrite their own history between requests.

When Claude Code, claude.ai or Claude Managed Agents manages the conversation history, there is nothing to migrate. The Claude Agent SDK qualifies too, with one condition: the system prompt given to it must stay the same. If the startup used the Agent SDK and rewrote that prompt partway through a conversation, the exemption would not apply.